**Q: installationPreference for a Claude Desktop org plugin. Boolean? What does it accept?**

It's a string, not a boolean. For a plugin deployed through the system-wide `org-plugins/` directory in Claude Desktop on 3P, the `installationPreference` field in `.claude-plugin/plugin.json` takes one of three values:

* `"available"` is the default. Users install the plugin themselves.
* `"auto_install"` installs the plugin automatically, and it stays uninstalled if a user uninstalls it.
* `"required"` installs the plugin automatically and hides **Uninstall**. If a user's copy is removed, it reinstalls at the next sync.

Leaving the field out of the manifest gives you the `"available"` behavior. A change from one value to another takes effect at the next sync, meaning at launch or when a session starts.